Kenji runs a company proxy that passes nothing along until an answer is fully generated. He notices that Claude Code abandons its first try fairly soon, then waits far longer on the second, and wonders whether that is a bug.

It is deliberate. When Claude Code retries a streaming request that received no response headers, the retry waits one second less than `API_TIMEOUT_MS`, the request timeout, which comes to just under 10 minutes by default. That lets it outlast a proxy or gateway holding the response until generation completes.

With `API_TIMEOUT_MS` set to `0`, the retry waits 10 minutes plus one second per 32KB of request body, or as long as the first attempt if that is longer.

Amazon Bedrock is the exception to both rules: there the retry uses the first attempt's deadline, and `API Error: No response from API` shows one duration instead of two.